**Is the token count the only size limit for Claude requests on Amazon Bedrock?**

*Asked by a developer planning an image-heavy app:* I intend to send Claude dozens of images and a few long documents per call on Bedrock's `bedrock-runtime` endpoint. If I stay under the model's token limit, am I safe?

**Answer:** Not necessarily, because a second limit applies. Amazon Bedrock restricts a request payload to 20 MB. That cap is on the size of the request, separate from the number of tokens in it. When you attach large documents or many images, you might reach 20 MB while still inside the token limit. For example, Claude 4.6 and later models have a 1M-token context window on `bedrock-runtime`, yet their requests must still fit within 20 MB.